The `legal-builder-hub` plugin, part of the anthropics/claude-for-legal repository, maintains three things. The first is a practice profile holding trusted sources, update preferences and deployment context. The second is an `allowlist.yaml` that gates installs, and the third is an install log. Its setup writes the practice profile and update preferences into a plain-text file that the plugin reads every time, and everything in it can be changed later.